# Worked Example: Three Records About Content on the Move

Suppose a page from the Claude Compliance API's `GET /v1/compliance/activities` endpoint contains these entries in `data`, trimmed to selected fields:

```json
[
  {"type": "claude_survey_responses_exported",
   "survey_id": "srvy_01HX...", "response_count": 42},
  {"type": "cowork_session_updated",
   "cowork_session_id": "sess_01HX...",
   "claude_project_id": "claude_proj_01HX..."},
  {"type": "design_project_artifact_published",
   "design_project_id": "design_proj_01HX..."}
]
```

**First record.** An organization admin downloaded the responses to an in-app survey as a CSV file. `survey_id` identifies the survey by its tagged ID, and `response_count` shows that 42 submitted responses went into the export. The file has one row per response, so it covers 42 responses. Each row holds:

- the member's email address, which is blank if it is no longer available, for example because the member left the organization
- the groups, department and cost center through which the member was invited
- the product in which the member answered
- the submission time
- the member's answers

**Second record.** The Cowork session whose tagged ID is in `cowork_session_id` was updated. Because `claude_project_id` has a value, the session was moved into that project. Had the session been taken out of its project instead, `claude_project_id` would be absent from the record.

**Third record.** This is a `DesignProjectArtifactPublished` object. Content from a Claude Design project was published as a claude.ai artifact, with the effect that a snapshot of one of the project's files can be viewed outside the project's sharing settings. The optional `is_public` field, left out of the trimmed record, is true when anyone with the link can view the artifact. By default a newly published artifact is visible only to the person who published it.